**Q: When the desk_agent assistant tallies a customer's earlier claims for the fraud score, which ones make the count?**

Under step 9.9 of the fictional Acme Insurance manual in the claude-cookbooks desk_agent eval, the prior claim frequency indicator looks at the claims ledger rows for this policyholder. A row counts when its status is "paid" and its loss date falls in the 36 months ending on the current date of loss. That window starts on the same calendar day 36 months earlier and runs through the day before the loss. Claims that were closed without payment stay out of the tally, and so does the claim currently being settled.